**Same session twice in a single paginated run**

*Overlap between runs makes sense to me, but session `cse_01WpQrStUvXyZaBcDeFgHjK6` appeared on two pages of one `order_by=updated_at` poll. Is pagination broken?*

It's working as designed. The Compliance API remote session list for Claude Enterprise repeats a session across overlapping runs, and a single run can repeat it too if the session is active while you're paging.

Handle both cases the same way:

- Key sessions on `id` and retain the latest entry.
- Fetch the transcript from `GET /v1/compliance/apps/sessions/remote/{session_id}/messages` again, even if `updated_at` matches what you stored.
- Deduplicate the messages in that transcript by their own `id`.